A developer at a consulting firm keeps shared reference files in a git submodule and stores large templates with Git Large File Storage (LFS). After he lists his plugin in the firm's catalog, colleagues find that those files are missing on their machines.

The catalog is a git-hosted plugin marketplace for Claude Desktop on 3P (third-party): a repository whose `marketplace.json` file lists Claude plugins. Claude Desktop doesn't fetch git submodules, and it doesn't fetch files stored in LFS, which explains the gaps. The fix is to give each plugin its own folder in the repository, such as `plugins/expense-policy`, and to commit everything that the plugin needs as regular files. He copies the submodule's contents into the plugin folder, takes the templates out of LFS, and commits them normally.